Authorizing a Zoom app more than once leaves only the newest token valid and invalidates the earlier ones. An integration that keeps sending an older token receives "The token has been revoked." The fix in the Zoom plugin's `oauth-errors.md` reference is to use the most recent token from the latest authorization. This OAuth failure carries the error code 4741.